SEP-1850, accepted on 2025-11-28, formalized a pull request-based workflow for SEPs, the proposals of the Model Context Protocol (MCP). Under it, each proposal is a markdown file stored in the `seps/` directory of the MCP specification repository. The workflow replaced the previous process built on GitHub Issues and established the file-based approach as the canonical way to author, review and accept SEPs. SEP-1850 is Final and describes the design as accepted, so later changes are not reflected in it.